Dana works as a traveling nurse and recently moved from Ohio to Arizona. A civil dispute is pending in the state she left, and she is handling it without a lawyer. Her worry is that a guidance tool might know the rules of only one place.

The Courtroom5 plugin for Claude is described in its marketplace listing as having three jurisdiction-aware tools, meaning tools that take account of where a matter is being heard. Together they cover serious civil matters across all 50 US states, which includes both of Dana's. The tools are:

- `case_intake_assessment`, which identifies viable claims and first steps
- `deadline_calculator`, which returns procedural deadlines and the consequences of missing them, by state and court level
- `next_step_guidance`, for users in the middle of litigation

The stated coverage is civil matters in US states.